**Pinning before an upload: protection and price**

Pinning fixes an organization-owned Claude Enterprise plugin to a chosen version, and it matters when content scanning is on. A version uploaded through the Plugins API is scanned in the background and never waits for the result. Should it become the served version, members are without the plugin until its `content_scan` reads `completed` with `pass` or `warn`. A pin set before the upload holds members on the current version while the scan runs. The price is permanence: a pinned plugin cannot be unpinned.